A parking-garage kiosk vendor has a Rust service that calls Claude on Amazon Bedrock through `bedrock-runtime`. The next release should use `bedrock-mantle`, and the developer goes looking for a second Cargo feature to enable.

There is none to add. In the Anthropic Rust SDK (beta), one Cargo feature, `bedrock`, turns on both Amazon Bedrock clients. What differs is the module imported from `anthropic::platforms`: `bedrock` for `bedrock-runtime`, and `bedrock_mantle` for `bedrock-mantle`.

```bash
cargo add anthropic --features bedrock
```

```rust
use anthropic::platforms::bedrock_mantle;
```

Claude Platform on AWS is a separate entry with its own names: its feature is `aws` and its module is `aws`. If the vendor later adds Microsoft Foundry, that platform follows the same matching pattern, with `foundry` as both the feature and the module.